**Troubleshooting: a long turn pauses, then behaves as if the machine restarted**

**Symptoms.** A session of self-hosted Claude Managed Agents on Kubernetes or Docker Compose goes quiet for several minutes, about an hour into a turn. Afterward the development server that the agent started in the background no longer answers, a download saved in `/tmp` is missing, and a test command appears to run a second time. The client received no event explaining this.

**Cause.** The sandbox, the environment where the agent runs commands, reached its time limit. On these two platforms a sandbox stops after about 1 hour, even mid-turn. The turn carries on in a new sandbox, and no event reports the switch. The replacement usually starts within about 2 minutes on Docker Compose and 6 minutes on Kubernetes.

**Matching symptoms to rules.**

- *Server down:* background commands are not restarted.
- *Download missing:* `/tmp` is lost. Files in `/workspace` survive, including whatever the interrupted tool call left there.
- *Test repeated:* the tool call that was cut off runs again from the start.
- *An error instead of a repeat:* this happens when your client had approved the interrupted call.
- *Memory out of date:* changes to memory stores that were not yet saved are lost.

**Resolution.** Raising the limit is not possible, since no setting changes it. Adjust the task instead: direct the agent to upload or push its work throughout the turn, and avoid commands that would do damage on a second run.